`thinking={"type": "between_tools"}` is the Anthropic Python SDK argument that turns off up-front thinking on Claude Sonnet 5.5, at `high` effort or lower. It is passed to `client.messages.create`, the Messages API call, next to `model="claude-sonnet-5-5"`. The answer is read from the blocks in `response.content` whose `type` is `"text"`.

```python
client = anthropic.Anthropic()

prompt = (
    "Classify this support ticket as billing, bug, or feature "
    "request. Reply with the label only: I was charged twice "
    "for my March invoice."
)

response = client.messages.create(
    model="claude-sonnet-5-5",
    max_tokens=1024,
    thinking={"type": "between_tools"},
    messages=[{"role": "user", "content": prompt}],
)

for block in response.content:
    if block.type == "text":
        print(block.text)
```